Effort levels for Claude Sonnet 5.5 are `low`, `medium`, `high`, `xhigh`, and `max`. The level controls how much the model thinks, which in turn affects quality, latency, and cost. On the Claude API the default is `high`. That default doubles as the recommended starting point, with two exceptions: agentic workloads and latency-sensitive workloads, each of which has its own starting recommendation.